`client.messages.create` in the Anthropic Python SDK is the call that carries a tool search request. The `tools` argument holds the regex variant of the tool search tool, followed by ordinary definitions (`name`, `description`, `input_schema`) that each add `"defer_loading": True` so they load only when discovered. This example uses `claude-opus-5-6`:

```python
client = anthropic.Anthropic()

response = client.messages.create(
    model="claude-opus-5-6",
    max_tokens=2048,
    messages=[{"role": "user", "content": "What is the weather in San Francisco?"}],
    tools=[
        {"type": "tool_search_tool_regex_20251119", "name": "tool_search_tool_regex"},
        {
            "name": "get_weather",
            "description": "Get the weather at a specific location",
            "input_schema": {
                "type": "object",
                "properties": {"location": {"type": "string"}},
                "required": ["location"],
            },
            "defer_loading": True,
        },
    ],
)
```